**Exit conditions for a Claude Managed Agents loop? Listing them for a Rust state machine.**

There are two. Leave the loop on `SessionStatusTerminated`, or on a `SessionStatusIdle` whose `stop_reason.kind()` is anything except `"requires_action"`. Two look-alikes are not exits. After an idle event with `requires_action`, keep reading. After a `SessionError`, log `event.error` and keep reading too, because a session that gives up follows the error with an idle or terminated event, and that later event is what ends the loop.

```rust
use anthropic::types::beta::sessions::events::BetaManagedAgentsStreamSessionEvents as Event;

while let Some(event) = stream.try_next().await? {
    match event {
        Event::SessionError(event) => eprintln!("Session error: {:?}", event.error),
        Event::SessionStatusIdle(idle) => {
            if idle.stop_reason.kind() != "requires_action" {
                break;
            }
        }
        Event::SessionStatusTerminated(_) => break,
        _ => {}
    }
}
```

These events come from the beta stream at `client.beta().sessions().events()`.